A logistics company runs dispatcher assistants in Python, Java and Go. Each service has hand-written code that filters Claude's reasoning out of the recent messages it keeps after a long conversation is summarized, and the team would like to delete all three filters.

Their summaries come from threshold compaction, a beta feature of the Claude Messages API (header `compact-2026-01-12`). On models with preserved thinking, thinking blocks kept after a summary fail the prefix check, which can cause a 400 error. The API can drop those blocks itself: set `prefix_mismatch_behavior` to `"drop_block"` in the thinking block binding settings and send the `thinking-binding-controls-2026-08-01` beta header.

The spelling depends on the SDK. Java and PHP use `prefixMismatchBehavior`, while C# and Go use `PrefixMismatchBehavior`. On Claude Sonnet 5.5 and Claude Haiku 5.5 the option works only with `thinking: {"type": "adaptive"}`; under other thinking settings there, the filters must stay.